Marta joined a logistics firm and noticed that her personal claude.ai subscription didn't seem to be involved when she used Claude Code on her work laptop. She wondered whether something was broken.

Nothing was. Her employer runs an LLM gateway, which is a proxy that an organization places between Claude Code and the model provider. Requests from Claude Code go to that proxy rather than straight to the provider. While a gateway credential issued by the organization is active, Claude Code authenticates with it instead of the developer's personal claude.ai login.

To see which credential her session uses, Marta runs `/status` in Claude Code. An `Auth token` or `API key` line that names `ANTHROPIC_AUTH_TOKEN`, `ANTHROPIC_API_KEY`, or an `apiKeyHelper` shows that the gateway credential is active, which explains why her own account is not being used.